To draft a litigation hold notice with Anthropic's legal plugin, a user passes `hold` or `discovery-hold` as the inquiry type. An individual's request to access, delete or correct data uses `dsr` or `data-subject-request`. A business team asking for an NDA maps to `nda` or `nda-request`, a vendor's legal question to `vendor` or `vendor-question`, and a privacy question to `privacy` or `privacy-inquiry`. Three types have a single keyword: `subpoena` for subpoena or legal process responses, `insurance` for claim notifications and `custom` for a custom template. Each keyword fills the argument of this command:

```
/legal-response [inquiry-type]
```